A screenplay feedback tool calls `client.messages.create` with a history that keeps growing as writers paste in new drafts. The developer has heard that the server can condense older turns by itself and wants to know which switches to flip.

The feature is compaction, a beta capability of the Claude API for Fable / Mythos 5/5.1/5.2, Opus 4.6+, and Sonnet 4.6+. In the TypeScript SDK (`@anthropic-ai/sdk`), turning it on takes three changes: call the beta namespace, list the beta in `betas`, and add an edit under `context_management`.

```typescript
const response = await client.beta.messages.create({
  betas: ["compact-2026-01-12"],
  model: "claude-opus-5-6",
  max_tokens: 16000,
  messages,
  context_management: {
    edits: [{ type: "compact_20260112" }],
  },
});
```

The two identifiers are spelled differently: the beta name uses hyphens, and the edit type uses an underscore. Earlier context is then summarized server-side once input tokens reach the trigger, 150K by default. Afterward, append the full `response.content` so that the returned `compaction` block goes back on later requests.